A made-up on-call conversation serves as one of the test fixtures in oncall-kit, Anthropic's GitHub reference implementation for running an incident on-call with Claude. In it, an engineer answers an `mq-stall` alert and works through investigation, root cause, fix and resolution in a handful of chat messages. None of it happened: the person, the dates and the incident itself are fictional sample content. This thread is stored at `test-fixtures/corpus/threads/INC-2019.md`.